`agent_with_overrides` creates a Claude Managed Agents session (beta) with overridden agent configuration. In a multiagent session, where a coordinator delegates to a roster of agents, the overrides reach two things: the coordinator, and the copies of it spawned through a `{type: "self"}` roster entry. They do not propagate to roster agents referenced by ID. Those agents always run with their own as-created configuration.